**What number should I put on the chart when benchmarking Claude models for an agent's cost?**

Chart the cost per completed task. That is the measure to compare when picking a model for an agent built with Claude, rather than the listed price per million tokens alone.

The recommended order of testing is to begin with Claude Opus 5.6, the starting point for most workloads, and then try cheaper configurations against it. You have two kinds to try: a lower effort level, or a lower-cost model, namely Claude Sonnet 5.6 or Claude Haiku 5.5. For reference, Claude Opus 5.6 lists at $4 input and $20 output per million tokens, and Claude Sonnet 5.6 at $2 and $10. Run your tasks on each configuration and divide spend by tasks finished.